A server that sends `notifications/events/list_changed` tells clients so in the same place where it announces support for MCP Events, the Beta Model Context Protocol extension for subscribing to upstream events. That announcement is an entry in the capabilities object of the `server/discover` result:

```jsonc
"capabilities": {
  "extensions": {
    "io.modelcontextprotocol/events": {
      "listChanged": true,
    },
  },
}
```

The key `io.modelcontextprotocol/events` advertises the extension, and the flag tied to the notification is `listChanged`.